**`external_key_id` and key rotation**

`external_key_id`, the field that links a Claude API Workspace to a customer-managed encryption key (CMEK) configuration, keeps the same value when key material is rotated. The field is write-once, so pointing the Workspace at a different key is not an available way to rotate. Rotation takes place on your cloud key management service (KMS), where you rotate the underlying key that the configuration refers to. The Workspace goes on carrying the `external_key_id` it had before.